**Q: I've been doing client accounting for years, and my understanding is that the Intuit Accountant Suite plugin for Claude can produce aging reports as well as the basic statements. Is that right?**

Yes. The plugin's listing in the Claude marketplace says it can run reports like P&L (profit and loss), balance sheet, and A/R and A/P aging, meaning aging for accounts receivable and accounts payable. The wording is "reports like" those, so they are offered as examples. Reporting sits alongside the other listed tasks, which are categorizing and matching transactions, reconciling accounts and closing the books. Because the plugin lets you switch between clients in one conversation with the same role-based access, you can run reports for different clients in a single chat.